A tutoring app keeps long conversations with students and uses prompt caching on the Claude API so that repeated parts of each request are reused. The developer notices that on some turns the conversation history is no longer read from the cache. Those are the turns where the code flips between letting Claude use the calculator tool and forbidding it.

The cause is `tool_choice`, the parameter that controls whether Claude calls a tool. When its value differs from one request to the next, for example `auto` followed by `none`, the cached messages are invalidated. The effect is limited to messages: the tool definitions and the system prompt remain in the cache.

To avoid this invalidation, the developer can hold `tool_choice` at one value across the conversation. The same rule applies under the names `toolChoice` (Java, PHP) and `ToolChoice` (C#, Go).